A help desk analyst, Nadia, gets tickets from people who can't find the setting for receiving Claude app updates more often.

That setting is Release channel in Claude Desktop, which offers Stable (the default) and Latest. It's available on all plans in Claude for Mac and Claude for Windows. Nadia checks these causes:

- **Old version:** The user should update to Claude Desktop 4.29.0 or later.
- **Linux or a Microsoft Store install:** Release channels aren't available there.
- **Managed computer:** If the IT team has set any Claude policy on the computer, Release channel doesn't appear. Claude Desktop follows Stable, even if the user chose Latest before.
- **Cloud provider:** When Claude Desktop is used on a cloud provider, Release channel doesn't appear, and the IT team sets the channel.

The plan isn't the cause in any of these tickets, since no plan is excluded.